**Self-test: Claude Enterprise MCP tunnel security, with answers**

An MCP tunnel connects Claude to MCP servers in your network through a tunnel client and a proxy. A TLS session encrypts traffic from Anthropic to that proxy.

**Q1. Put a request's stages in order.**
The member's app sends it to Anthropic through Anthropic's content delivery network (CDN). From Anthropic it crosses the CDN and reaches the proxy over the tunnel client's connection. The proxy decrypts it and forwards it along a route to the MCP server.

**Q2. The CDN logs the hop from Anthropic to the proxy. What can it learn from those logs?**
Neither the requests nor the credentials in them, as long as it only forwards or logs that hop. The session also keeps systems in between from changing MCP payloads. The first hop differs: the CDN can read tool arguments and results between the app and Anthropic.

**Q3. A routing fault occurs. Can another customer's proxy receive your request?**
No. The TLS session prevents delivery to another customer's proxy.

**Q4. An attacker has your connect token, which authenticates the tunnel client, and the server certificate's private key, but not the certificate authority's (CA's) key. Are your requests safe?**
They aren't. A connect token with either private key lets the attacker run a proxy that Anthropic trusts and read requests, OAuth tokens among them.

**Q5. Where should an unauthenticated health check listen?**
On a port with no route, because a route exposes each path on its internal host and port. Metrics endpoints and MCP servers without sign-in go on an unrouted port too.